**Sentiment about people as a restricted topic in smart reports**

Sentiment about people is a restricted topic in Claude smart reports, which analyze team usage of Claude on Claude Enterprise plans. It covers two things: feelings about a specific named person, and that person's morale. A report's custom questions can't ask about either one, whether adapted from a template or written from scratch. Sessions that Claude identifies as involving this topic are used only for aggregate analysis and show no session summary.